**Q: Why does the reasoning behind a `k12-lesson-plan-creation` math lesson show up at the end instead of the start?**

The skill's math guidance places rationale after the teaching path on purpose: a teacher who is prepping reads the arc first and the reasoning second. In this skill from Anthropic's k12-teacher-skills repository, the rationale lives under "If you adapt this lesson", the last part of the plan, which follows the exit ticket. It names the 2–3 parts the lesson depends on, each written as the part itself in a noun phrase, with brief reasoning. One of them is the lesson's central representation, meaning the visual or model students work with, along with a one-sentence explanation of why it is used.